**Q: Is there an Anthropic webinar on Agent Skills I can watch whenever, and who presents it?**

Yes. Anthropic offers "Agent Skills: Transform Claude from Assistant to Specialized Agent" as an on-demand webinar, so it is not tied to a live session time. The featured speaker is Marius Buleandra, a member of Anthropic's Applied AI team and a former YC founder. Anthropic bills the session as a technical deep dive. Its subject is Agent Skills, which are reusable packages of an organization's workflows and expertise for Claude. Buleandra explains how Skills can automate work that used to take hours and shows viewers how to build custom skills.